**Qt and GTK: language used with the Zoom SDK**

Qt and GTK are the two GUI toolkits that the Zoom plugin's "SDK Wrappers and GUI Integration" guide compares for Linux desktop apps on the Zoom SDK. In the language row of that comparison, Qt is listed as "C++ (native)" and GTK as "C++ (GTKmm wrapper)". Both options mean writing C++, but a Qt app uses its toolkit directly, while a GTK app reaches its toolkit through GTKmm. The guide is part of the partner-built Zoom plugin in Anthropic's knowledge-work-plugins repository.